**Three origins of URLs, three attributes**

Three origins can supply the URLs that a Claude Managed Agents agent's `web_fetch` tool may fetch: user message text, the results of custom tools, and the results of the web_search and web_fetch tools. Terraform reports each through its own read-only attribute, respectively `user_input`, `client_tool_results` and `server_tool_results`. The object that contains them is `url_sources`, which the public beta Anthropic Terraform provider exposes in the `anthropic_beta_agent` data source at this path:

```
tools.agent_toolset_20260401.configs.web_fetch.url_sources
```